**Q: With a resource URI template like `file://documents/{name}`, the handler gets `name` already parsed out, right?**

Not in the example from the Node/TypeScript guide in Anthropic's mcp-builder skill (anthropics/skills), which covers v1 of the MCP TypeScript SDK and is only for projects already on v1. There the handler passed to `server.registerResource()` receives the whole URI as a string and extracts the parameter itself with a regular expression. When the URI doesn't match, it throws an "Invalid URI format" error. On a match, it loads the document and returns a `contents` array whose entry holds `uri`, `mimeType` and `text`:

```typescript
async (uri: string) => {
  const match = uri.match(/^file:\/\/documents\/(.+)$/);
  if (!match) {
    throw new Error("Invalid URI format");
  }

  const documentName = match[1];
  const content = await loadDocument(documentName);

  return {
    contents: [{
      uri,
      mimeType: "text/plain",
      text: content
    }]
  };
}
```